**I'm new to Anthropic's `ant` command-line tool. My text lives in a file on disk. Do I have to paste it into the Claude API request by hand?**

No pasting is needed. The `ant` CLI supports an `@path` reference: an `@` followed by the path of a file. When you use one for a string field of a request, `ant` inlines the file's contents into that field, so the request carries the text of the file. This is one of the conveniences that `ant` offers over `curl`, where you write the JSON body yourself. It sits alongside the CLI's other ways of building a request body, which are typed flags and YAML on stdin.